**Choosing an email connector in Claude for Outlook**

If your organization's email runs on Outlook and you want Claude to work with it, skip the Gmail connector, which is set up by signing in to a Google account and accesses only that account's data. Claude has a separate connector for Outlook organizations, named Microsoft 365, and that is the one to pick instead.